**THREAT_MODEL.md: the entry point table**

"The vulnerability detection agent" is a Claude Cookbook recipe published April 22, 2026. It uses the Claude Agent SDK in Python with claude-opus-4-7 and shows a refined THREAT_MODEL.md as sample output for its demo program `canary`. The "Entry points & trust boundaries" table in that file has four columns:

```
| entry_point | description | trust_boundary | reachable_assets |
```

Each row names one place where input enters the program, describes it, states which trust line the input crosses, and lists what can be reached from there.